Three is the minimum number of working example prompts or use cases a developer supplies to show the core functionality of an MCP server, plugin, or other software submitted to Anthropic's directories for Claude. Anthropic also needs a standard testing account, with sample data, to check that everything functions. Users need verified contact details and support channels for product or security concerns, plus documentation that covers operation, intended purpose, and troubleshooting. All four items are developer requirements in the Anthropic Software Directory Policy.